# Troubleshooting: a workspace role update fails with 400 or 403 (Claude API)

**Symptom.** You try to change a user's workspace role through the Update Workspace Member endpoint of the Claude API, `POST /v1/organizations/workspaces/{workspace_id}/members/{user_id}`, and the call returns an error status where you expected 200.

**Where to look.** Open the response body and find `error.details.error_code`. This nested field is where the endpoint reports its specific error codes, so it is the place to tell which of them you received.

**Codes specific to this endpoint.**

| Value of `error.details.error_code` | HTTP status |
|---|---|
| `workspace_member_limit_exceeded` | 400 |
| `sandbox_egress_restricted` | 403 |

If the status is 400, check whether the field holds `workspace_member_limit_exceeded`. If the status is 403, check whether it holds `sandbox_egress_restricted`.

**When neither code appears.** Update Workspace Member can also return the general HTTP errors that any method of the Claude API can return. A failed call is therefore not always one of the two cases in the table, and you should confirm the code in the body before you attribute the failure to either of them.

**Checking the request.** While you investigate, compare your call with what the endpoint expects. The method is POST, the path holds the workspace and the user, and the body has one parameter, `workspace_role`, of type `WorkspaceRole`, which gives the new role for the user. A body such as `{"workspace_role": "workspace_user"}` has the expected shape.